**Q: We're evaluating the Zoom Meeting SDK for a Windows desktop app. How much of a meeting can it control beyond audio and video?**

According to the Windows Meeting SDK skill in the partner-built Zoom plugin for Claude, the Zoom Meeting SDK for Windows has 35+ feature controllers. A controller is an object, obtained from the meeting service, through which an application uses one meeting feature. The areas the skill names are audio, video, chat, recording, participants, screen sharing, breakout rooms, webinars, Q&A, polling, whiteboard, captions and AI companion. It ends that list with "etc.", so these are examples and the full set is larger. The skill also says one pattern works for all of these features.